**Q: Installing Claude Code on my trusty old Mac ends with `dyld: Symbol not found: _ubrk_clone` and a line about `libicucore`. No idea what any of that means. Help?**

Your macOS version is older than the Claude Code binary supports. In general, `dyld: Symbol not found`, `dyld: cannot load`, or `Abort trap: 6` during installation means the binary is incompatible with your macOS version or hardware. A `Symbol not found` message that references `libicucore` points to an outdated macOS.

The loader may instead reject the binary's load commands, which has the same meaning:

```text
dyld: cannot load 'claude-2.1.42-darwin-x64' (load command 0x80000034 is unknown)
Abort trap: 6
```

Claude Code requires macOS 13.0 or later, so update macOS if yours is older.